**Why does `type` appear twice when a Claude message references an uploaded file? Looks redundant.**

The two fields answer different questions. The outer `type` names the kind of content block in the Messages API request: `"image"` for a picture, or `"document"` for a PDF or text document. The inner `type`, inside `source`, is `"file"`. It says the content lives in the Files API, and it is paired with `file_id`.

```python
picture = {"type": "image", "source": {"type": "file", "file_id": image_file.id}}
report = {"type": "document", "source": {"type": "file", "file_id": uploaded.id}}
```

In this Python snippet, `image_file` and `uploaded` are results of `client.files.upload(...)`. Only the outer value changes with the kind of file. The Files API is out of beta (Python SDK 0.124.0 or later, no beta header) and unavailable on Amazon Bedrock and Google Vertex AI.